Devon builds a scoreboard renderer for an amateur chess league. Each picture sits in an OpenCV matrix, and he needs to know how to hand those pictures, one after another, to a Zoom meeting as shared content.

The virtual share example in the Zoom plugin's Windows Meeting SDK guide (partner-built/zoom-plugin in anthropics/knowledge-work-plugins) shows the per-frame work. It converts each frame from BGR to YUV420 with OpenCV, computes the byte length as `yuv.total() * yuv.elemSize()`, passes the buffer to `sendShareFrame` on the stored `IZoomSDKShareSender*` named `share_sender_`, and sleeps 33 milliseconds before the next frame.

```cpp
cv::Mat yuv;
cv::cvtColor(frame, yuv, cv::COLOR_BGR2YUV_I420);

char* buffer = (char*)yuv.data;
int width = frame.cols;
int height = frame.rows;
int frameLen = yuv.total() * yuv.elemSize();

share_sender_->sendShareFrame(buffer, width, height, frameLen);

std::this_thread::sleep_for(std::chrono::milliseconds(33));
```

The width and height come from the original `frame`, while the buffer and length come from the converted `yuv`.